**Q: Can I stash a Claude resumption token in our database, come back whenever, and tweak the request when I resume?**

Don't design around either assumption yet. Resumable Messages, the Claude API beta enabled with the header `resumption-2026-10-08`, lets a later request continue a paused turn by using a token, and it comes with documented limits. Three of them affect your plan: how long the token lives, how large it is, and which request fields can change. Lifetime bears on "whenever", size bears on your database column, and the field rules bear on your tweaks. Anthropic's Resumable Messages requests and limits reference covers all three, along with stops that return no token.

The token is in `stop_details.resumption` when a turn can be resumed:

```json
{"type": "available", "token": "..."}
```

Check for `available` explicitly, since new types can be added.